Finding out which firmwares can be updated in Zoom Phone takes a granular OAuth scope of its own. The firmware update rule scopes, built on `firmware_update_rule` and `list_firmware_update_rules`, are listed for the rule endpoints and not for this one. As recorded in the `oauth` skill of the Zoom plugin for Claude in anthropics/knowledge-work-plugins, `phone:read:list_firmwares:admin` or `phone:read:list_firmwares:master` is what the "List updatable firmwares" endpoint needs.